**Cloud environments in Claude Code: plan availability**

A cloud environment in Claude Code is the configuration that a cloud session runs in, covering things such as network access, environment variables, and setup scripts. Cloud environments apply to cloud sessions, so they are relevant on the plans that offer those sessions: Pro, Max, Ultra, and Team. On Enterprise, cloud sessions are available to users whose seat includes Claude Code.